A science museum's agent posts exhibit outage notices to Slack. The museum's backend has just exchanged its tokens for newer ones, and the developer's plan is to archive the stored login's whole container and rebuild it from scratch.

Claude Managed Agents can rotate the credential where it is. A vault stores credentials for MCP servers, and the PHP SDK updates one with `$client->beta->vaults->credentials->update`. The credential ID comes first, positionally, and the vault's ID follows as the named argument `vaultID`. The `auth` array still includes `'type' => 'mcp_oauth'` and supplies the new `access_token`, the new `expires_at`, and the new `refresh_token` nested under `refresh`.

```php
$client->beta->vaults->credentials->update(
    $credential->id,
    vaultID: $vault->id,
    auth: [
        'type' => 'mcp_oauth',
        'access_token' => 'xoxp-new-...',
        'expires_at' => '2026-05-15T00:00:00Z',
        'refresh' => ['refresh_token' => 'xoxe-1-new-...'],
    ],
);
```